EFS, short for Enterprise Frontier Safeguards, launched in beta on November 23, 2026 on Claude Platform, Claude Platform on AWS, and Claude Models on Google Cloud (Anthropic managed). It provides Zero Data Retention (ZDR) to eligible organizations that use Claude's most capable models. Anthropic doesn't retain prompts and responses. Encrypted copies of them, named Sealed Safety Data, go to a bucket in the customer's own cloud account. A workspace on Anthropic-managed storage isn't on EFS, because Anthropic stores that workspace's Sealed Safety Data.